**The `state` field of `BetaWorkLeaseState`**

In the Claude API's beta Environments reference, `BetaWorkLeaseState` describes a work item's lease as the server holds it, and its `state` field reports the current state of that environment work item. The field takes exactly one of five string values:

```
"queued"
"starting"
"active"
"stopping"
"stopped"
```

It appears in the object alongside `last_heartbeat`, `lease_extended` and `ttl_seconds`.